A missing or archived dependency, such as a vault, makes a self-hosted Claude Managed Agents server do two things to a scheduled deployment (an agent run at set times): it refuses the run and pauses the schedule. Use the server API key to list the runs that have errors, and fix the deployment based on each error. A run marked as a success needs its own check, since success is recorded when the session starts even if a model call fails afterward. Read the session history to confirm that the agent finished.